A chat window for a travel agency crashes whenever a customer types a second message while the agent is still busy. The developer traces it to date-formatting code that receives no timestamp.

This is expected behavior in Managed Agents sessions on Amazon Bedrock. In results from the beta List Events endpoint, `processed_at` is optional on `user.message`, `user.interrupt`, `user.tool_confirmation` and `user.custom_tool_result` events. The field is omitted while the event is still queued. A queued interrupt can look like this:

```json
{
  "type": "user.interrupt",
  "id": "sevt_01AbCdEfGhJkMnPqRsTuVwXy",
  "sent_by": null
}
```

The fix is to check whether `processed_at` exists before formatting it and to show a label such as "queued" when it is absent. On a `user.message`, the timestamp marks when the agent finished processing that message.